Scope and token errors in a Zoom integration can trace back to picking the wrong OAuth flow at the start. An app acting on behalf of users needs User OAuth (`authorization_code`), while backend automation on one's own account calls for S2S (`account_credentials`). A device without a browser uses device flow, and a chatbot-only scenario uses client credentials. This mapping and its warning are the first check in the OAuth 5-Minute Preflight Runbook of the partner-built Zoom plugin for Claude.